**Getting only the translated text**

A tool that turns Spanish product reviews into Japanese knows both languages in advance and wants only the converted text back. A prompt for Claude can say exactly that:

```
Translate the user's message from Spanish to Japanese. Respond with only the translation.
```

Spelling out the language being translated from and the language being translated into follows Anthropic's guidance for translation with Claude, which is to name both languages.